**When exactly does a subagent stop counting against its session's limit on self-hosted Claude Managed Agents? I assumed once it finishes working.**

Going quiet doesn't release the slot. A subagent thread counts until it's archived or terminated, so an idle thread holds its slot just as a busy one does.

The number of slots per session comes from `limits.max_live_subagent_threads` (`CMA_LIMITS__MAX_LIVE_SUBAGENT_THREADS`). It defaults to `25` and accepts values from `1` to `4000`. Suppose an agent has started 25 subagents under the default and 20 of them are idle. All 25 slots are still taken, and the agent can't start another subagent. Room opens up when threads are archived or terminated, or when you raise the limit.